**Q: Once everything is translated, how does the Claude Code Migration Kit deal with the pile of compile errors?**

That is Step 4 (Compile), run by `prompts/05-survey-build.md`. A single scripted survey build runs the compiler across the whole codebase and emits the error list as a machine queue. The queue is sliced by module and ordered leaves-to-root. Parallel fixers, the agents that repair the errors, work through it without compiler access. Only one process runs the build, and that is the daemon that owns it. The cycle of building and fixing repeats until the build is clean. When the target's typecheck is cheap (TypeScript, Go), this step dissolves into Step 3 instead of being batched.